# Code review: path handling in a team's Claude Code scripts

The reviewer checked this change against Claude Code 2.1.325 (November 13, 2026), which tightened several rules about folders and symbolic links.

```bash
# last line of the WorktreeCreate hook; "trees" is a symlink inside the project
echo "$PWD/trees/feature-x"

# plugin development launcher
cd ~/work
claude --plugin-dir ./team-plugin
```

**Hook output.** The printed path goes through the `trees` symlink. The release changed EnterWorktree to refuse a `WorktreeCreate` hook path that goes through a symlink inside the project. Print the real path:

```bash
realpath "$PWD/trees/feature-x"
```

**Launcher.** The session starts in `~/work`, above the plugin. Since 2.1.325, `.claude/skills` folders in `--plugin-dir` plugins don't load from a session started above them. Start Claude Code inside `team-plugin` to get those skills.

**Teammate folders.** The pull request assumes that tmux teammates begin wherever the shell last ran `cd`. The release changed tmux and iTerm2 teammates, and new sessions from the agents view opened with ←, to begin in the session's folder.

**Self-hosted runner.** The description mentions symlinking the repository path on the runner. Self-hosted runners were changed to refuse a session whose session folder or repository path is a symbolic link. The exception is the checkout made by a `checkout` hook.

**Container job.** The new worktree is later mounted into a container for a `-p` run. For `-p` and SDK runs in a mounted worktree or submodule, allow rules from `.claude/settings.local.json` take effect only after the folder is trusted.